**Q: We have a team repo. I want some Claude Code variables just for me, some for everyone on the project, and maybe some company-wide later. Where does each kind go?**

The settings file whose `env` key holds a variable determines who receives it:

- `~/.claude/settings.json` applies to you in every project.
- `.claude/settings.json` applies to everyone working in the project and is checked into source control.
- `.claude/settings.local.json` applies to you in that project only.
- Managed settings, which an admin deploys, apply to everyone in your organization.

If several files set the same variable, settings precedence decides, and a managed entry overrides user or project settings. Project and local settings also can't set some variables, such as `CLAUDE_CONFIG_DIR`.